# Listing Skills with `anthropic_beta_skills`

The Anthropic Terraform provider, installed from the registry address `anthropics/anthropic`, manages an Anthropic organization and its Claude Managed Agents resources as code. It is public beta software, so later releases may bring breaking changes that require edits to a configuration. Among its data sources, the blocks that read existing information into a configuration, is `anthropic_beta_skills`, which lists skills.

## Inputs

Nothing in the block is required. It accepts three optional arguments:

| Argument | Type |
|---|---|
| `betas` | List of String |
| `max_items` | Number |
| `source` | String |

The `betas` argument concerns the request itself. Its strings are sent in the `anthropic-beta` header, and they are sent in addition to whatever `betas` the provider already has, so the data source's list adds to the provider's list.

## Output

Results arrive in one read-only attribute called `items`, a list in which each element is an object describing a skill. Every element has six attributes, all of them read-only:

- `id`
- `display_name`
- `latest_version_id`
- `source`
- `created_at`
- `updated_at`

The last two are strings in ISO 8601 format. The `created_at` value records when the skill was created, and `updated_at` records when it was last updated.

Because all three arguments can be left out, the shortest valid use is an empty block:

```hcl
data "anthropic_beta_skills" "all" {}
```

Other parts of the configuration then read the list as `data.anthropic_beta_skills.all.items`.